A configuration error results when a driver for Claude's beta browser toolset (Anthropic Python or TypeScript SDK) is told to turn on an operation it has no implementation for. Turning on `read_console` in a class that lacks it is an example. The error doesn't arise if the class overrides `execute`. Otherwise, check that each member you enable through `configs` is one the class implements.